# Worked Example: Tracing Which Credential the Anthropic Terraform Provider Uses

With the default `platform`, a provider block of the Anthropic Terraform provider checks six places for a credential and uses the first one that is set:

1. `api_key`, `auth_token`, or `profile` in the block
2. `ANTHROPIC_API_KEY`
3. `ANTHROPIC_AUTH_TOKEN`
4. The `ant` CLI profile named by `ANTHROPIC_PROFILE`
5. Workload identity federation: `ANTHROPIC_FEDERATION_RULE_ID`, `ANTHROPIC_ORGANIZATION_ID`, and `ANTHROPIC_IDENTITY_TOKEN_FILE`
6. The `ant` CLI's active profile

Suppose a developer's shell sets both `ANTHROPIC_API_KEY` and `ANTHROPIC_PROFILE`, and the configuration has two blocks:

```terraform
provider "anthropic" {
  organization_id = "00000000-0000-0000-0000-000000000000"
}

provider "anthropic" {
  alias           = "research"
  organization_id = "00000000-0000-0000-0000-000000000000"
  profile         = "research" # ant auth login --profile research
}
```

**The first block** sets no credential of its own, so the search moves to step 2 and stops at `ANTHROPIC_API_KEY`. The profile named by `ANTHROPIC_PROFILE` sits at step 4 and goes unused.

**The aliased block** stops at step 1, because `profile` is set inside it. This pairing of `alias` and `profile` is how a configuration holds a second credential, and a resource selects it with `provider = anthropic.research`.

**Removing variables changes the first block's result.** If `ANTHROPIC_API_KEY` is unset and `ANTHROPIC_AUTH_TOKEN` is also absent, the block uses the profile named by `ANTHROPIC_PROFILE`. With that gone too, it tries the three federation variables, and last of all the active profile. For CI, the provider's docs say to use a federation profile instead of those three variables.